**Which individual Claude plan has which limit**

A weekly usage limit exists on all three individual Claude plans that include Claude Code: Pro, Max, and Ultra. A separate weekly limit for Fable is found on two of them, Max and Ultra. The five-hour session limit applies to Pro and Max subscribers. For someone looking for an account without that five-hour session limit, the answer is an Ultra plan account, provided it is verified.